People who use Daniel's travel-planning server keep mistyping city names when they fill in arguments. His Model Context Protocol (MCP) server can already suggest matching values as someone types, but it says nothing about that ability when it describes itself to clients.

Daniel needs the `completions` field of `ServerCapabilities`. In the MCP 2026-07-28 schema, `ServerCapabilities` is the object that lists what a server supports, and `completions` is present if the server supports argument autocompletion suggestions. The field is optional and its value is a JSON object. The minimum baseline declaration is an empty one:

```json
{
  "completions": {}
}
```

The presence of the key is what carries the meaning, so the empty object is enough to state that his server can suggest argument values. A server without autocompletion suggestions leaves the field out.